**Briefing: Zoom Meeting SDK errors that mean a request was refused**

Some Zoom Meeting SDK errors report that an app, account or call was blocked or not permitted. This briefing gathers them from the Windows Meeting SDK troubleshooting guide (v6.7.2.26830) in the partner-built Zoom plugin for Claude.

*The application is refused.* Error 6603 is named `RESULT_UNKNOWN_ERROR`, yet it means that the account is blocking the Meeting SDK application. The guide files it with the OBF/anonymous join errors.

*The join or raw data access is refused.* OBF and ZAK are the token types that these errors ask for. An app that joins anonymously meets 504, `MEETING_FAIL_APP_CAN_NOT_ANONYMOUS_JOIN_MEETING`, and must provide one of the two. An app that wants raw data with a privilege token also needs an OBF token authorized by the host, which is the meaning of 503, `MEETING_FAIL_USER_LEVEL_TOKEN_NOT_HAVE_HOST_ZAK_OBF`.

*The phone call is refused.* Three phone codes contain the word Block. `PhoneFailedReason_Block_No_Host` (6) stops a call-out before the host joins. `PhoneFailedReason_Block_High_Rate` (7) is a block due to high cost, and `PhoneFailedReason_Block_Too_Frequent` (8) is a block due to high frequency. Call out can also fail at the account level with 103025, when the account does not support it; the call out feature should then be verified.

*The account is refused.* Error 103024 means that the account does not support the requested feature, and the advice is to verify account features. A blacklisted account returns 103039 and a restricted one returns 102016/103014. Both require contacting support.